**What convinced Pendo that building on Claude was the real thing?**

Pendo's Chief AI Officer, Zain Lakhani, pointed to how Novus began. Novus is Pendo's product for finding and fixing usability issues in customer applications, and at the start he and Pendo's CEO were the only two people working on it. They shipped production software with the Agent SDK, and Lakhani said that result is what convinced the company "this was real." He drew a broader conclusion from it as well: "If two people, one of whom is also running a company, can build and launch a product, the barrier to entry is much lower than people think."